**Receiving images from MCP tools in Ruby**

Tool results from an MCP (Model Context Protocol) server can carry images as of Anthropic Ruby SDK 2.23.0, released 2026-12-18. The change affects existing beta code: a loop over `mcp_tool_result` content that treats every item as text must now inspect the type, since an item may be an image block. To use the feature, replace any earlier MCP beta header with this one:

```
mcp-client-2026-11-21
```